**Q: Our Claude Desktop managed profile selects the Claude API, and we've set `forceLoginOrgUUID`. So the Claude Console sign-in option is restricted to our org as well?**

Not by that key alone. `forceLoginOrgUUID` is the managed-profile key that limits standard Claude Desktop sign-in to your Claude organization and, in a machine-level profile, makes the app ignore an inference provider that a user sets up. When the profile selects the Claude API, though, the key by itself doesn't limit **Sign in with Claude Console**. Treat limiting Claude Console sign-in to your organizations as a separate task, and don't count it as covered just because `forceLoginOrgUUID` is deployed.